**Q: I assumed every way of calling Claude through AWS goes to some `amazonaws.com` Bedrock host with InvokeModel. Is that so for Claude Platform on AWS too?**

Only one of the three offerings works that way. Each has its own base URL and API surface:

| Offering | Base URL | API surface |
| --- | --- | --- |
| Claude Platform on AWS | `aws-external-anthropic.{region}.api.aws` | Claude API (`/v1/{endpoint}`) |
| Amazon Bedrock `bedrock-mantle` | `bedrock-mantle.{region}.api.aws` | Messages API at `/anthropic/v1/messages` |
| Amazon Bedrock `bedrock-runtime` | `bedrock-runtime.{region}.amazonaws.com` | Bedrock Converse / InvokeModel |

What you described is `bedrock-runtime`. Claude Platform on AWS, which Anthropic operates, exposes the Claude API itself under `/v1/{endpoint}`. Watch the path when moving code from `bedrock-mantle`: its Messages API path begins with `/anthropic`, and the Claude Platform on AWS path does not.